An auditor wants proof that only Anthropic assumes the IAM roles created when a bucket was connected for Enterprise Frontier Safeguards, in beta on Claude Platform on AWS. The test is whether every `AssumeRole` call into those roles comes from the Anthropic account listed in the setup file, `804820989669` for Claude Console setup files. Even for a bucket located in another region, the auditor should switch AWS CloudTrail to `us-east-2` and open **Event history** there. A caller from elsewhere goes to the Anthropic account team.